**Q: If my agent gets cut off by the output token limit, how often is the work already good enough?**

Seldom, in Anthropic's internal repository-task benchmark, which used a plain Claude API agent loop. Among attempts that a 16,384-token output cap brought to an end, these still passed:

- Claude Opus 5.5: 1 of 66
- Claude Fable 5.1: 9 of 117
- Claude Fable 5.2: 20 of 226

Even the best of these ratios, Claude Fable 5.2's, is below one in ten, and Claude Opus 5.5 had just one survivor. For similar coding work, expect an attempt stopped by a cap this low to be a failure in most cases.